**Changing a practice profile by asking**

To adjust a playbook preference or an escalation threshold without opening a file, a product counsel user can simply state the change. Saying "update my playbook to prefer X" or "change my escalation threshold to Y" is enough, and whichever skill is relevant writes it into the practice profile, the plugin's stored configuration. Users learn of this option from the note Claude is told to give at the end of setup in the cold-start-interview skill, which ships with the Product Counsel Plugin (product-legal) in Anthropic's claude-for-legal repository.